**Q: We run Claude through Google Cloud. Can I give my Managed Agents session an advisor there, or do I have to use something else?**

On Claude Models on Google Cloud (Anthropic managed), use the Messages API. The advisor tool, which lets a faster executor model consult a higher-intelligence advisor model mid-generation, is in beta on that platform, and the Messages API is the only API listed for it. Its availability there has no Managed Agents entry.

In practice, you add a tool of type `advisor_20260301` to the request's `tools` and send the beta header `advisor-tool-2026-03-01`. The Managed Agents form of the advisor, set in an agent's `multiagent` block, is listed in beta for the Claude API and for Claude Platform on AWS.